# Test plan for a client that supports both fallback credit redemption modes

**Scope.** The client retries refused Claude requests on another model with a `fallback_credit_token` (fallback credit beta, `fallback-credit-2026-07-01`) so the conversation isn't cached at our expense twice. It supports the modes `strict` and `best_effort`. Tests use stubbed responses.

| Scenario | Expect with `strict` | Expect with `best_effort` |
| --- | --- | --- |
| Token fails a check | 400, nothing billed | Served, normal price |
| Redemption unavailable | 529 | Served, normal price |
| Token requires continuing, retry repeats instead | 400 | Served; server tools rerun and are billed again |
| Continued response, token fails | 400 | 400 on models that reject prefill |

**Assertions beyond status codes**

1. A served response isn't recorded as credited until `usage.fallback_credit` has been read. `best_effort` makes the need obvious, but the reasons `reprice_unavailable` and `not_enabled` can occur under `strict` too. Both mean that the request was served with no credit, and the client should change nothing.
2. The streaming stub emits the object in `message_start` and again in the final `message_delta`. The client attaches it to that response alone.
3. The `best_effort` path keeps its 400 handler, because the last table row still errors.
4. The client distinguishes 529 from 400 under `strict`, since the first means unavailable redemption rather than a failed check.

**Out of scope.** We write no tests for token lookup or revocation, since no endpoint offers either, and outside message threads the API stores nothing about a token. One negative test remains: the cost estimator strips `fallback_credit_token` before calling token counting, which rejects that field.